**Following a Claude course with only AWS access**

A backend developer at a property-management firm is taking Claude Platform 101, the course on building on the Claude Platform. Several lessons have Python samples that create their client with `anthropic.Anthropic()`. Her company reaches Claude only through its AWS account, and she has no Anthropic API key.

She can adapt the samples for Claude in Amazon Bedrock by replacing three things: the import, the client line, and the model ID. For the bedrock-mantle endpoint and Claude Sonnet 5, she uses:

```python
from anthropic import AnthropicBedrockMantle

client = AnthropicBedrockMantle(aws_region="us-east-1")
```

In each `client.messages.create` call, she sets `model="anthropic.claude-sonnet-5"`, because Bedrock model IDs start with `anthropic.`. The client finds her AWS credentials by itself.

The swap won't cover every lesson. Some of the course's samples use features that Claude in Amazon Bedrock does not support.